**Decision Guide: Is a Project Ready for the Zoom Meeting SDK for React Native?**

The partner-built Zoom plugin in Anthropic's anthropics/knowledge-work-plugins repository on GitHub includes a skill named `zoom-meeting-sdk-react-native`. Four questions, drawn from that skill, show whether a project fits.

**Is the goal to embed Zoom meetings in a React Native iOS or Android app?** If so, and the package is `@zoom/meetingsdk-react-native`, this is the skill's intended use. It deals with JWT auth, join/start flows, platform setup and native bridge troubleshooting.

**Which React Native version does the app run, and does it use Expo?** The skill reports that the docs current at its writing noted React Native support up to `0.75.4`. An app on a later version lies beyond that noted range. Expo, according to the same note, is not supported.

**Can the team configure native dependencies?** Installing the wrapper does not remove that work, because the native iOS/Android Meeting SDK dependencies must still be configured. On iOS, setup involves the Podfile and optional ReplayKit/app group fields, covered in `references/ios-setup.md`. On Android, it involves a Gradle dependency and options mapping, covered in `references/android-setup.md`.

**Is there a backend to generate the JWT?** The skill says JWT generation should stay on the backend and that the SDK secret should never be embedded in the app. A design that ships the secret inside the mobile app breaks that instruction.